**Developer questions about Claude Ship's `/ship` command and PR Steward**

*How do I try Claude Ship on my own change?*
Update Claude Code and run `/ship` when the change is ready. Anthropic began rolling the command out in Claude Code and the desktop app on November 23, 2026, the day it introduced Claude Ship, its product for reviewing, fixing, and approving pull requests.

*What does the command do?*
Claude pushes the code, opens a pull request, and reviews the change. It then works through feedback and failing checks to help make the pull request ready to merge.

*Does `/ship` bypass branch rules?*
What can merge is governed by the developer's permissions and the branch rules of the repository.

*What is PR Steward?*
It is one of Claude Ship's two beta agents, and it works to keep a pull request green. It steps in when CI checks fail, when merge conflicts appear, and when review feedback arrives from Claude Ship's Code Review, from other review tools, or from teammates.

*Can PR Steward merge my pull request?*
It is designed neither to approve nor to merge pull requests.

*How do I see what it did?*
PR Steward leaves a comment after every push. The comment says what it changed and how to undo the change.

*How do I direct it or call it off?*
To steer the work, post a comment with `@claude` and an instruction. To have it step back, comment:

```
@claude stop
```